**With the LSEG plugin, who does what: Claude or LSEG? And what sort of work is it meant for?**

According to the LSEG plugin listing, "Claude handles the orchestration; LSEG provides the institutional-grade content." In other words, Claude coordinates the work while the data and analytics come from LSEG. The listing gives four example uses. An analyst can build DCF (discounted cash flow) models with live yield curves, or draft morning notes with real-time news. A user can also rebalance portfolios with current cross-asset pricing, and analyse deals with actual financing economics.